**Reference card: exceptions around long and streamed Claude API calls in Python**

Four exceptions are worth recognizing when Python SDK code asks Claude for long output.

| Exception | Meaning | Response |
| --- | --- | --- |
| `anthropic.APIConnectionError` | The connection was lost | Retry |
| `anthropic.RateLimitError` | The request was rate limited | Wait, then retry |
| `anthropic.APIStatusError` | The API returned an error | Read `status_code` from the exception |
| `ValueError` on a non-streaming call with large `max_tokens` | The SDK refused the request | Stream, or override `timeout` |

The first three belong in handlers around a stream. The `try` encloses the whole `with` block, including the loop over `text_stream`, and `APIStatusError` comes last:

```python
try:
    with client.messages.stream(
        model="claude-opus-5-6",
        max_tokens=64000,
        messages=[{"role": "user", "content": "Draft a user manual"}]
    ) as stream:
        for text in stream.text_stream:
            print(text, end="", flush=True)
except anthropic.APIConnectionError:
    print("\nConnection lost. Please retry.")
except anthropic.RateLimitError:
    print("\nRate limited. Please wait and retry.")
except anthropic.APIStatusError as e:
    print(f"\nAPI error: {e.status_code}")
```

The fourth row comes from the SDK itself. When a request does not stream and the SDK estimates that it will run past roughly 10 minutes, the SDK raises `ValueError`. The guard exists because idle connections drop. Any one of three changes suppresses it:

- Add `stream=True` to the `client.messages.create()` call.
- Replace the call with the `client.messages.stream()` helper, as in the code above.
- Override `timeout` explicitly.